# What a PreModelSwitch hook is told about a model change

Claude Code hooks are handlers that run automatically at fixed points in a session. The `PreModelSwitch` event, available in Claude Code v2.1.251 or later, fires before Claude Code applies a model switch that the user or a client requested. Along with the input fields common to all hooks, the handler receives a description of the pending switch.

Three fields identify the models. `from_model` holds the ID of the model being left, and `to_model` holds the ID of the destination; the hook's matcher is compared against the canonical name of that destination. `requested_model` preserves what the request named, which may be an alias such as `opus`, a full model ID, or `null` if the request was for the default model. Typing `/model opus` during a Sonnet 5 session produces `"claude-sonnet-5"`, `"claude-opus-5"`, and `"opus"` in those three fields.

A fourth field, `source`, records the origin of the request:

* `"command"` covers requests such as `/model <name>`, the Model setting in `/config`, and turning on fast mode.
* `"picker"` means a model picker.
* `"sdk"` means an Agent SDK host or Remote Control sent a `set_model` request, or changed the model inside an `apply_flag_settings` request.

The other five fields describe the cost of re-sending the conversation to the new model: `context_tokens`, `prompt_cache_warm`, `cache_ttl`, `estimated_cache_write_usd`, and `pricing`. They let a hook present that figure while the switch is still pending.

With this input the handler has three outcomes available. It can let the switch proceed, ask the user to confirm it, or cancel it. Exiting with code 2 cancels the switch, and so does returning a top-level `decision: "block"`.